**How to retrieve conversation content with the Compliance API**

1. **Confirm that the workload is Claude Enterprise.** The content and session endpoints serve only Claude Enterprise content. Claude Console workloads, and Claude API workloads authenticated with an API key, expose administrative and resource events through the Activity Feed (the Compliance API's event log), but their prompt text and model responses are unavailable. The single exception is a flagged message returned by the Safety Cases API.

2. **Use the Activity Feed for context only.** It tells you that a chat was created, a file uploaded, or a project changed, along with who did it and when. Prompts and responses are not in it.

3. **Obtain the right key.** Content requires a Compliance Access Key carrying `read:compliance_user_data`.

4. **Call the endpoints that match the content.** Message bodies and file contents come from the chat, message, and file endpoints. With the same key and scope, the local session endpoints return Cowork, Claude Code, and other sessions that users ran on their machines or in Claude add-ins while signed in with a Claude Enterprise account.

5. **Note which products are in beta.** Session coverage is stable for three products: Cowork, Claude Code, and Claude for Microsoft 365. Beta coverage applies to Claude Science, the add-ins for Google Docs, Google Sheets, and Google Slides, Claude in Chrome, Claude Tag, and the new projects experience.

6. **Check content retention separately.** Chat, file, and project content is kept under your organization's configured retention rules, which default to indefinite, and a user can delete it sooner. The Activity Feed's own retention runs independently of that policy.